One question settles how Ruby code should remove an environment in Claude Managed Agents (beta): does any session still reference it? If none does, outright removal is available through `client.beta.environments.delete(environment.id)`. If some do, deletion will not go through. The option for that case freezes the environment as read-only while those sessions carry on with their work, and its name is `client.beta.environments.archive`.

```ruby
# Sessions still reference it
client.beta.environments.archive(environment.id)

# Nothing references it
client.beta.environments.delete(environment.id)
```